A math tutoring app wants students to see an outline of the steps as well as the result. By default, the Claude Messages API returns thinking blocks, the output of Claude's reasoning, with their text left out. The Python code below requests a summary from Claude Opus 5.6, reads it from `block.thinking` on `"thinking"` blocks and reads the answer from `block.text` on `"text"` blocks. The same output is useful for debugging a prompt. What enables it is the `display` key, nested in `thinking` and set to `"summarized"`.

```python
import anthropic

client = anthropic.Anthropic()

question = "A tank fills at 12 L/min and drains at 5 L/min. How long to reach 210 L?"

response = client.messages.create(
    model="claude-opus-5-6",
    max_tokens=16000,
    thinking={"type": "adaptive", "display": "summarized"},
    messages=[{"role": "user", "content": question}],
)

for block in response.content:
    if block.type == "thinking":
        print(f"Steps: {block.thinking}\n")
    elif block.type == "text":
        print(f"Result: {block.text}")
```